`name` is the human-readable label of a memory store, a named container for agent memories, according to the documentation for the `anthropic_beta_memory_store` data source in the Anthropic Terraform provider. It is a string of 1–255 characters. The name also has a functional role: the slug used for the store's mount path under `/mnt/memory/` is derived from it.